A PDF bigger than 30MB is not out of reach in the Claude apps, even though 30MB is the usual per-file size limit. Claude can work on such a document inside the sandbox where it runs code, and the PDF does not have to be loaded into the context window for this. That sandbox is the computing environment supplied by code execution and file creation, a Claude feature that all plans include on web, Claude Desktop and Claude Mobile.